How intensively a trial is monitored depends on its level of risk in protocols drafted under Anthropic's clinical-trial-protocol skill. The authority cited for this is the FDA guidance "Oversight of Clinical Investigations — A Risk-Based Approach to Monitoring". Monitoring itself may be done on-site and/or centrally. These instructions belong to the Monitoring Plan in protocol Section 10.7, Clinical Monitoring, and the skill is found in the GitHub repository anthropics/healthcare.